The `/ai-governance-legal:customize` skill in Anthropic's claude-for-legal repository includes examples of how Claude should explain a change's downstream effects. For a move in risk posture from middle to conservative, the example says more use cases are flagged as conditional rather than approved, more AI impact assessment (AIA) follow-ups surface, and vendor AI redlines become more conservative. For a new escalation contact, it says `/use-case-triage`, `/vendor-ai-review` and `/reg-gap-analysis` will include that contact on the relevant risk bands.